**Q: I'm writing a helper for one of the Claude SDKs that depends on a beta feature. My plan is to document that callers must pass the beta header themselves. That's the convention, isn't it?**

A: No, the convention is the opposite. Under the rules the Claude SDKs share, recorded in the anthropic-sdk-rust CLAUDE.md, a method for a beta API adds that API's `anthropic-beta` value by default. The value is joined with whatever betas the caller supplied, since `anthropic-beta` is a comma-joined list header. A helper that needs a beta adds it the same way, and it doesn't ask the caller to add it.